Telescope control software at an amateur observatory is written in Rust, and its maintainer wants Claude to consult sky conditions through a couple of tools before suggesting targets. A friend's Go project does this with a single run-to-the-end call, but nothing similar turns up in the Rust SDK.

The friend is using the tool runner, a beta helper on Claude Platform that runs tools when Claude calls them, handles the request/response cycle and manages conversation state. It is available in the Python, TypeScript, C#, Go, Java, PHP and Ruby SDKs. The Rust SDK doesn't have one, so there is no runner to iterate over and no method that runs it to completion.

The maintainer writes the manual loop, in which the Rust program itself handles tool calls, tool results and conversation management.